HTTP and ws are the two Model Context Protocol (MCP) server types that authenticate with tokens, according to the quick reference in plugin-dev's mcp-integration skill for Claude Code plugins. HTTP uses REST transport and is best for API backends and token auth. The ws type uses WebSocket transport and is best for real-time and streaming work. The skill's token example for HTTP is:

```json
{
  "type": "http",
  "url": "https://api.example.com",
  "headers": {
    "Authorization": "Bearer ${API_TOKEN}"
  }
}
```